**Inspecting what a tool was given and what it returned**

When debugging a tool use in a Claude Managed Agents session, such as a `bash` call, look at that use's tool span in the OpenTelemetry trace. The content mode must be Full content rather than the default, Metadata only. The two values sit under different prefixes: the arguments passed to the tool are in `gen_ai.tool.call.arguments`, while the result it returned is in `anthropic.tool_result.content`.